A solo general counsel at a small private company needs board approval for a bank signatory change. The company has no searchable archive of past board approvals, only a few sample documents recorded in her practice profile.

The `/written-consent` skill, part of the corporate-legal plugin in Anthropic's claude-for-legal repository, covers this case. When no consents repository is connected, it tells Claude to extract the format from the seed consents (sample prior consents) in `~/.claude/plugins/config/claude-for-legal/corporate-legal/CLAUDE.md`. No precedent search is possible, so the draft follows house format without substantive precedent matching, and Claude is to say so:

> No consents repository is connected, so I'm working from your seed documents for format. For this action type specifically, you may want to check whether you have a prior consent to use as a substantive starting point.

Her next step is to look for an earlier bank authorization.